Much of Dmitri's server code is plumbing. His MCP (Model Context Protocol) server asks the client's model for a reply, sees a tool request, runs its own tool, and sends the result back in another call. He would rather hand that cycle to the client.

SEP-1577, Sampling With Tools, created 2025-09-30, described this as a possible follow-up. The server would allowlist its own tools in the sampling request with a dedicated definition:

```typescript
{
  type: "server-tool"; // MCP tool from same server.
  name: string;
}
```

The client would then call those tools itself in an agentic loop, and the server would stop calling tools and injecting their results into later sampling calls. Because this was outside the SEP's scope, under SEP-1577 Dmitri's server still runs that loop through `sampling/createMessage`.